**Three candidates for one menu option.** Users of our workflow builder pick who runs each step from a dropdown, and we're adding Claude Managed Agents as a choice. The vote is between "Claude Agent", "Claude Code Agent" for the dev steps and "Claude Cowork Agent" for the office steps. Thoughts?

Only one candidate survives. "Claude Agent" is allowed, and it is the label Anthropic prefers for dropdown menus in products that integrate Claude Managed Agents (beta). "Claude Code Agent" and "Claude Cowork Agent" are both on the not-allowed list, whatever kind of work the step does, as are the shorter "Claude Code" and "Claude Cowork". Use "Claude Agent" for both the developer steps and the office steps.